**The verification step for tunnel releases does not depend on the installer**

Verifying the release is a step in deploying the MCP tunnel stack for Claude Enterprise, and it has two fixed properties. Its timing is before deployment. Its content is identical whether the stack goes onto Kubernetes with Helm or onto a Linux host with Docker Compose, so neither method has its own variant of the step.